**We want to scale the knowledge-wiki quickstart to a much bigger corpus. What size limit will we hit first?**

Watch the per-file cap. The wiki is plain markdown kept in a Claude Managed Agents memory store, and the quickstart notes that a file in that store is capped at 100 KB. Two files are the ones it flags for a larger corpus: the entity page for the main company, and the red-flags file, `escalations.md`. With more documents, both reach 100 KB sooner, and at that point they have to be split into linked files. Plan for that split when you move beyond the recorded `core` tier, which held 8 filings and 2.8 MB of text.